A rejection reason in the authorization log of the Claude Tag gateway sample (anthropics/claude-tag-wif-gateway-sample), for instance `unmapped_subject`, reflects nothing more than a comparison between the agent's subject and the gateway's config. It cannot show that the agent belongs to the right organization, and the log can include agents of other organizations. Before an operator pins a subject copied from the log, regardless of its reason, the operator must confirm that it begins with the organization's Subject prefix.